"Needs a reply", "needs reading" and "FYI" are the three action buckets used in the Claude Cowork message sweep, which rounds up unread Slack, Teams and Gmail messages by topic. When the prompt asks Claude to sort each topic into one of them and to draft replies for the first bucket, drafts appear only where the user would actually type an answer. Everything else remains easy to skim.